**Q: We've got a pile of outside addresses in TRES that nobody has named. What's a practical way to get them into a spreadsheet so the team can label them?**

The TRES Finance plugin for Claude Code handles this with its `tres-export-3rd-party-contacts` skill. It pulls unidentified external addresses from `accountTxsSummary`, removes duplicates and sorts the addresses by activity. The output is an XLSX workbook with two tabs: an import-ready Contacts tab and an Address details tab. The workbook is built for labeling and then re-importing into TRES, and the plugin's `tres-import-contacts` skill imports labeled contacts from a CSV or XLSX file.